`pause_turn`, exposed in the Claude Go SDK as `anthropic.StopReasonPauseTurn`, signals that a server-side tool reached its iteration limit. A manual tool-use loop continues the turn by sending the request again, with the paused assistant response already in the history. Anthropic's example loop allows 5 resumes in a row and then fails; any response that is not paused sets the counter back to zero. Once a response has a container, its ID goes on every later request.

```go
messages = append(messages, resp.ToParam())
if resp.StopReason == anthropic.StopReasonPauseTurn {
    pauses++
    if pauses > 5 {
        log.Fatal("turn still paused after 5 resumes")
    }
    continue
}
pauses = 0
```